While inspecting raw responses from a veterinary clinic's scheduling agent on `claude-opus-5-5`, a developer spots a thinking block with no text sitting directly ahead of a `tool_use` block. Meanwhile the receptionists complain that the chat says nothing between lookups. The two observations can share a cause. A progress update, Claude's short note on what it found and what comes next, is returned as a thinking block of its own, positioned right before the tool call that it introduces. That block is empty by default, so an app that displays only text blocks appears silent. To fill it in on the Messages API, set `thinking.display` to `"updates"` and send the `thinking-display-updates-2026-08-18` beta with each request, because this setting is in beta. Then render thinking blocks that have text.